A developer maintaining a tutoring app keeps a small debug panel that lists the kinds of content blocks in each conversation turn. After the move to version 1.0.0 of the Claude API's TypeScript SDK (`@anthropic-ai/sdk`, which sends API version `2026-10-21`), the panel's old assumption, that anything other than a string must be a list, stops being safe.

The cause lies in `BetaMessageParam`, the beta type for a request message. It is now a union of user, assistant and system types, and the system type's `content` is optional, so `content` may be `undefined`. Testing for an array handles both strings and missing content:

```typescript
// Before
const types =
  typeof message.content === "string" ? [] : message.content.map((block) => block.type);

// After
const types = Array.isArray(message.content) ? message.content.map((block) => block.type) : [];
```

The indexed type `BetaMessageParam["content"]` also admits `undefined`. A helper that handles only user or assistant content should be typed with `BetaMessageContentParam`.